# Review notes: a nightly report task in Claude Code

A teammate proposed a cloud scheduled task in Claude Code (research preview) that publishes a nightly report as an artifact, a page Claude publishes. The review raised four points.

**"The team can open the report as soon as it's published."** A new artifact starts private in both auto mode and Accept edits mode. Others can't open it until it is shared.

**"The task publishes a new page each night, so the report stays current."** To keep one page current, publish the artifact yourself and give it to the task. When a run leaves it unchanged, open that run from the task's detail page, where you can answer a permission prompt or see what Claude couldn't change.

**"Publishing never prompts."** In auto mode, where a classifier model allows or blocks actions in place of your approval, Claude publishes without asking after the classifier allows it. A publish matching an ask rule is one case that still prompts. Accept edits mode has separate rules that auto mode doesn't use. There, a run started by the schedule or **Run now** can publish a new artifact unprompted. The proposal includes file downloads, which are a runtime capability like connector calls, so in Accept edits mode Claude either asks first or can't add them.

**"We'll set network access on the task."** Network access, environment variables, and setup scripts are controlled by the cloud environment the task uses. Each run inherits that environment's network policy, so the proposal should name its environment.